Work on an MCP server might still finish after Claude Managed Agents (beta, with async tools) has closed the call with an error result. The MCP server isn't asked to cancel if the call hit its time limit, if it rejected a status check, or if the checks failed repeatedly. It is asked to cancel if the call requested input, which no session can supply, or if Anthropic's server ended the script, as at an interrupt. Outside cases such as these, Anthropic's server keeps checking status to the end. The long call in question is an MCP Task.